`SKILL.md` is the file that every skill served over the Model Context Protocol (MCP) MUST contain at the root of its directory, under the Skills Extension proposal SEP-2640 (created 2026-04-23, Final status). The file MUST begin with YAML frontmatter that has at minimum the `name` and `description` fields, as the Agent Skills specification defines them. The value of `name` is the skill name. More broadly, an MCP-served skill MUST conform to the Agent Skills specification.